**Pulling events off the stream one at a time**

*First week with async Rust, so bear with me! I opened a streaming request to the Claude API and now I have a `stream` variable. How do I get things out of it, and how do I avoid looping forever?*

Declare it mutable with `let mut stream`, then ask for the next event with `try_next()` inside a `while let` loop:

```rust
let mut stream = client.messages().create_stream(params).accumulate().await?;
while let Some(event) = stream.try_next().await? {
    // one event per pass
}
```

Each pass through the body deals with a single event. When the Claude API Rust SDK has no more events to give, the `Some(event)` pattern stops matching and the loop exits, so no counter or manual break is needed.